Run the tests, read the traceback, guess at a fix, repeat. That is how a museum's lone programmer has been moving an audio-guide script writer from a 0.x release of the Anthropic Python SDK to 1.x. Each error shows that something broke, but not what the new code should look like.

The SDK's upgrade guide replaces that loop. `MIGRATION.md` in the Python SDK repository takes each breaking change between 0.x and 1.x and shows it as a pair: the code before and the code after. It also gives the command for upgrading the package, so that step needs no guessing either.

```
https://github.com/anthropics/anthropic-sdk-python/blob/main/MIGRATION.md
```

A practical order is to copy the upgrade command from the guide, then go through the changes one at a time, matching each "before" snippet against the audio-guide code and rewriting the matches to follow the "after" snippet.